**Q: What does `/matter-update` do in the claude-for-legal litigation plugin?**

`/matter-update` is a skill in the litigation-legal (Litigation Counsel) plugin of Anthropic's GitHub repository anthropics/claude-for-legal. It appends a dated event to a matter's history file and refreshes that matter's row in the matter log. The skill is meant for new developments, status changes, risk re-assessments, deadline shifts and changes in settlement authority, so it fits whenever someone wants to note a development or record a status change against the portfolio. Its argument hint is:

```
[slug] [brief event description]
```

The slug identifies which matter is being updated, and the description is a short note about the event.